After one unexpectedly large bill, the IT lead at a game studio started reminding developers by email to go easy on Claude Code. Reminders don't cap anything, and she wants a real ceiling.

Claude Code spend controls, which consist of spend limits and rate limits, do this job, and their location follows the provider. On Teams and Enterprise, administrators set them in Organization settings at claude.ai/admin-settings/usage. On Claude Console, they take the form of organization limits and workspace limits. On third-party clouds there are two routes: the budget controls of the cloud itself, or a Claude apps gateway, which sits between developers and the provider and supports per-user spend limits. The studio is on Claude for Teams, so the lead opens claude.ai/admin-settings/usage. A studio on Amazon Bedrock would choose between AWS budget controls and the gateway.